A franchise bakery's agent depends on head-office code that calls the Claude API with head office's key. The franchise developer has tried to relocate that call and can't.

Claude Managed Agents (beta) has a fallback for a call that can't leave a `limited` cloud sandbox: trusted organizations. Once head office is on the list, its API keys and access tokens work in the franchise's sandboxes as those from the session's organization (the one running the session) do. The cost is exposure. Malicious code in a sandbox can send the franchise's data to a trusted organization, so only organizations trusted with everything in those sandboxes belong on the list. Calls that fail with a key from any organization still have to move, as do calls that trigger another organization's Claude Code routine. Some organizations, such as those on Claude Platform on AWS, can't use the list.